"How to integrate APIs seamlessly," an article Anthropic published on October 27, 2025, recommends analyzing an API's documentation upfront to understand its rate limits, the caps on how many requests a client may send. The analysis helps identify three things before deployment: the rate limit thresholds, the counting method (per user, per IP or per API key) and the reset windows. The article says this prevents the trial-and-error cycle of discovering rate limits through production failures.